**The client's opening decides stateless or legacy handling in MCP**

Opening with `initialize` puts an MCP (Model Context Protocol) client under the rules of the legacy version it negotiates (`2025-11-25` or earlier). The scope is the session over HTTP, or the stdio process over stdio. Sending a request with modern `_meta` attached leads to stateless handling under revision `2026-07-28` instead. A server that implements both behaviors and picks one by looking at the client's opening is a dual-era server.